# Design Note: Components for a Report Q&A Tool on the Claude API

**Goal.** Users ask questions about a company report, and Claude responds using the relevant part of it. The design is retrieval-augmented generation (RAG), following the six-step pipeline in Claude Academy's "Building with the Claude API" course.

**Step ownership.**

| Step | Work | Component |
|---|---|---|
| 1 | Chunk the report | Application code |
| 2 | Embed each chunk | Embedding model |
| 3 | Store the embeddings | Vector database |
| 4 | Embed the user's query | Embedding model |
| 5 | Find the most similar embeddings | Vector database |
| 6 | Build the final prompt | Application code, then Claude |

**Chunking and embedding.** The report is not embedded whole. We first cut it into manageable pieces of text, called chunks, and then pass each one to the embedding model. The model returns an embedding, a list of numbers standing for that chunk's content.

**Normalization.** We do not plan to write normalization code. Normalization rescales a vector so that its magnitude equals 1.0; a two-number vector of [0.97, 0.34], for example, becomes [0.944, 0.331]. Embedding APIs typically perform this step automatically. Because that is the typical behavior and not a universal one, we will confirm it for the embedding API we select.

**Storage.** Chunk embeddings go into a vector database. This is a specialized kind of database, optimized for keeping long lists of numbers, comparing them and searching through them, which matches the needs of steps 3 and 5. It receives the chunk embeddings once they are generated and later answers the request for those closest to a query.